# Runbook: A Claude Managed Agents Agent with Memory in a Self-Hosted Sandbox

This runbook covers our release-notes agent, which runs as Claude Managed Agents sessions in a self-hosted sandbox, meaning a sandbox that we host ourselves. It depends on three changes dated August 19, 2026.

**Memory.** Sessions in a self-hosted sandbox became able to attach memory stores on that date. The work is done by the SDK worker, and the Python, TypeScript, and Go SDK workers were the ones named for it. The worker handles two directions:

1. It downloads each attached store into the sandbox at the store's `mount_path`.
2. It syncs the agent's changes back to the store.

**Web access.** The agent should read only our vendors' changelogs, which keeps its summaries on topic. The limit goes on each tool's entry in the `configs` array of `agent_toolset_20260401`, using `allowed_domains` or `blocked_domains`:

```json
"configs": [
  { "name": "web_fetch", "allowed_domains": ["changelog.example.com"] },
  { "name": "web_search", "allowed_domains": ["changelog.example.com"] }
]
```

The `web_fetch` entry also takes `max_content_tokens`, and the `web_search` entry also takes `user_location`.

**When a run looks wrong.** Open the session in the Claude Console. The redesigned session viewer has a timeline minimap, a transcript grouped by model request, and an Inspector panel.

| Question | Inspector view |
|---|---|
| What was mounted for the session? | Mounted resources |
| How were the web tools used? | Per-tool statistics |
| What did the session cost? | Session details and cost |
| What exactly happened? | Raw events |
| What did each thread do? | Per-thread activity |